**Direct email operations on `ActionContext`**

`ActionContext`, passed to action handlers in the Claude Agent SDK email-agent demo (TypeScript), has seven direct email operations that take an email ID. The two label methods also take the label. Its `sendEmail` method requires `to`, `subject` and `body`, accepts `cc`, `bcc` and `replyTo` optionally, and resolves to `{ messageId }`.

```typescript
archiveEmail(emailId: string): Promise<void>;
starEmail(emailId: string): Promise<void>;
unstarEmail(emailId: string): Promise<void>;
markAsRead(emailId: string): Promise<void>;
markAsUnread(emailId: string): Promise<void>;
addLabel(emailId: string, label: string): Promise<void>;
removeLabel(emailId: string, label: string): Promise<void>;

sendEmail(options: {
  to: string;
  subject: string;
  body: string;
  cc?: string;
  bcc?: string;
  replyTo?: string;
}): Promise<{ messageId: string }>;
```